A shared spreadsheet at a mobile banking startup has a tab called "Claude in Slack: what we changed." Developers are supposed to add a row whenever their automation updates a channel, and half of them forget. The team lead asks whether the platform notes these changes itself.

It does. The automation uses the Claude Tag API, a beta for Claude Enterprise organizations that changes and audits settings for Claude Tag, which is Claude working as a teammate in Slack. Claude Tag changes record events in the Activity Feed, and the Claude Tag Activity Feed events reference lists the events that a change records. The lead can compare that list with the spreadsheet's columns to see what the feed covers.

For the present state rather than past changes, the API's audit features show which settings apply in a channel and where each one comes from.